**Seeing every field of a Managed Agents plan without touching anything**

Suppose `agents/summarizer.md` and `environments/cloud.yaml` have just been written, and the question is exactly what the Anthropic CLI would create or update on the Claude API. A read-only answer is available: the complete plan is printed field by field, and no resource is modified. It comes from adding `--dry-run -v` to the sync command, `ant apply`, on `ant` 2.18.0 or newer.

```sh
# prints the plan with every field, changes nothing
ant apply --dry-run -v agents/summarizer.md environments/cloud.yaml
```